**The Yes, do it and No thanks buttons**

A Claude Tag private suggestion, the Slack thread card visible to just one person, has two buttons. **Yes, do it** tells Claude to treat the suggestion as your request, and Claude starts on it in the thread. The card then disappears, and a message visible to everyone in the thread says you accepted the suggestion and quotes it. **No thanks** removes the card, and Claude posts nothing.